An escape-room company's booking backend keeps a settings file for the Claude agent that drafts game-master checklists. One colleague saved only the ID there, and another saved the ID together with a version number. They wonder whose entry works for starting a run.

Either one does. In Claude Managed Agents (beta `managed-agents-2026-04-01`), a run is a session, created with `POST /v1/sessions`, and its `agent` field accepts two ways of identifying the agent. The short way is the ID as a plain string:

```json
"agent": "agent_abc123"
```

The longer way is an object whose `type` is `"agent"`, carrying the `id` and a numeric `version`:

```json
"agent": {"type": "agent", "id": "agent_abc123", "version": 1}
```

The first colleague's entry fits the string, and the second colleague's fits the object. In both cases the agent must already have been created through `POST /v1/agents`.